**Will a Claude Tag block entry catch `http://` URLs and package installs too?**

Plain HTTP, no, and some package installs escape it as well. Domain entries, the allow and block rules in a Bundle, act only on traffic through Agent Proxy. In an environment that Anthropic hosts, the environment's network access setting governs these instead:

- plain HTTP requests
- some package installs
- pages that Claude opens with its fetch tool

A block entry alone therefore leaves a gap. To keep the fetch tool and plain HTTP requests off a blocked host, you must also use an environment that doesn't allow that host. The Claude Tag API that manages domain entries is in beta, for Claude Enterprise organizations only.